A backend developer spends his afternoons writing a function, writing its tests, running them, reading the errors and starting over. He wants to wire an AI assistant into that loop without leaving the tools he already uses.

Ramp, a financial operations platform, did this with Claude Code. According to Anthropic's customer story, Ramp developed extensions that connect Claude Code to its testing frameworks through the command-line interface. The approach works because Claude Code can be invoked from the terminal and can process standard input/output streams, the text channels that traditional developer tools read from and write to. Ramp engineers pipe inputs and outputs between Claude Code and their testing frameworks, building custom abstractions that automate the repetitive cycle of writing code, creating tests and fixing errors, all through familiar interfaces in their existing development environment.